**CoinGecko in Claude: whole-market view too, or just one coin at a time?**

Whole-market views are included. The CoinGecko connector for Claude tracks the overall crypto market with a global snapshot. It also shows which sectors and narratives are leading, and its listing gives DeFi (decentralized finance) as an example. For daily movement, the connector surfaces today's trending coins along with the top gainers and losers. Someone who wants a broad picture can therefore ask Claude about the market as a whole, about the leading sectors, or about which coins are trending, gaining or losing the most.